**Why would a Claude federation rule need a `condition` on top of `subject_prefix`? I thought the prefix handled all the matching for Idira SWA workloads.**

One case calls for both. Idira Secure Workload Access (SWA) can issue SPIFFE IDs where a pod or container name sits partway through the ID, with more segments after it. For that layout, the Workload Identity Federation rule puts the `*` in `subject_prefix` at the position of the name and adds a `condition` that checks the rest of the ID.

The reason is scope. A `subject_prefix` ending in `*` grants access to every workload whose SPIFFE ID starts with that prefix, so the later segments go unchecked by the prefix alone. The `condition` narrows the match again. When the name is the final segment, a trailing `/*` is the approach.